At month end, a small business needs reconciled accounts and something to hand its accountant. Claude can check the books against sales settlements, card spend, and payroll, and where figures disagree it points to the individual transaction. The results include a profit and loss statement (P&L) in plain English and a close packet prepared for the accountant. In Anthropic's Claude for Small Business plugin, which runs in the Claude Cowork desktop app, this work is done by the `/close-month` workflow.